A developer who maintains an open-source charting library has a weekly job that assembles the same pieces each time: pick the agent, pick the environment, attach the GitHub repository, then send an opening message. The setup script has grown long, and it still depends on a machine that is awake on Mondays.

In Claude Managed Agents, a scheduled deployment holds that whole setup in one object. It bundles everything a session needs: the agent, the environment, and optionally files, GitHub repositories, memory stores and vaults. On top of that it carries a `schedule`, which says when to fire, and `initial_events`, the events that kick off each run.

Each firing then creates a session autonomously. Attaching a `github_repository` resource needs a cloud environment. The feature is in beta under the `managed-agents-2026-04-01` header, which the SDK sets automatically for `client.beta.deployments.*` calls.